`client.files.retrieve_metadata(file_id)` fetches the details of one file in the Claude Files API. It takes the file's ID string and returns an object with fields such as `filename` and `mime_type`. The method is part of `client.files` in the Anthropic Python SDK, which needs version 0.124.0 or later and no beta header. The Files API is not available on Amazon Bedrock or Google Vertex AI.

```python
import anthropic

client = anthropic.Anthropic()

file_info = client.files.retrieve_metadata("file_011CNha8iCJcU1wXNR6q4V8w")
print(f"Filename: {file_info.filename}")
print(f"MIME type: {file_info.mime_type}")
```